**Will the integration break without warning?**

A platform lead, Esteban, is reviewing a proposal to have a dozen internal scripts start cloud Claude Code runs over HTTP. He hesitates, because he has been woken before by interfaces that changed overnight.

The scripts would call the `/fire` endpoint of Claude Code cloud scheduled tasks (formerly routines). It ships under a dated beta header:

```text
anthropic-beta: experimental-cc-routine-2026-04-01
```

While the feature is in research preview, its request and response shapes, rate limits, and token semantics may all change. Breaking changes arrive behind new dated versions of the beta header, and the two most recent previous header versions continue to work, giving callers time to migrate. That guarantee does not extend to older versions. Esteban has the team keep the header value in one shared setting, so that moving to a newer version means a single edit.